**Fixing the batch error for `fallbacks`**

The Claude API rejects a batch with this 400 `invalid_request_error` when a request in it sets `fallbacks`, the field for the server-side fallback beta:

```text
requests[{index}] (custom_id='{custom_id}'): The `fallbacks` parameter is not supported for batch requests.
```

The `{index}` and `{custom_id}` values point to the offending request. Remove `fallbacks` from it and from any other request in the batch that carries the field. For batch requests that get refused, follow the separate procedure for retrying refused batch requests.